How does a lead agent learn who is on its team, and how does it pass along a job? The developer of a marathon-event planner started answering both by pasting a helper directory into the prompt and stubbing a dispatch function.

Neither is needed in Claude Managed Agents (beta). Once a coordinator declares a roster in its `multiagent` field, its thread receives delegation tools automatically. `list_agents` lets it see the roster, and `send_to_agent` lets it task or message a roster member. The coordinator decides when to use them.

The developer's effort goes elsewhere. Each helper, such as the course mapper or the volunteer scheduler, needs a unique `name` and a `description` saying what to hand it, because the coordinator chooses from those. The coordinator's `system` prompt should say what to delegate and what is too small to bother with. Spawning returns immediately, and the helper's report arrives in a later turn.